A support-tools engineer named Marcus keeps rewriting "hurry up" instructions for his team of Claude agents and cannot settle on a wording that asks for speed without giving up correctness.

The Python notebook "Multi-agent teams under latency pressure and budgets" in the Claude Cookbook supplies a ready phrase, stored as `TIME_MATTERS`:

```python
TIME_MATTERS = (
    "\n\nTime matters here: do not spend time that can be avoided, and the earlier a correct "
    "result is obtained, the better."
)
```

Its authors tried a number of phrases and believe this one offers an acceptable balance between latency and quality. Calling `run_team(question, latency_pressure=True)` appends it once to the lead agent's task and to every helper's brief, and also shows each agent a running clock line such as `[elapsed 252s]`. The default model is `claude-fable-5-1`; the approach is not fully tested on Claude Opus 5 and earlier models, where results may differ.